Every incoming request is being rejected by Hannah's authenticity check. She hashed only the request body and compared the bare hash with the header, and the two never match.

The Zoom plugin's webhook server example, in Anthropic's knowledge-work-plugins repository, lays out how a Zoom webhook signature is verified. The server builds the message `v0:{timestamp}:{body}`, with the timestamp taken from the `x-zm-request-timestamp` header. It hashes that message with HMAC-SHA256 using the webhook secret and takes a hex digest. It prepends `v0=` to the hash and compares the result with the `x-zm-signature` header.

```javascript
const message = `v0:${timestamp}:${JSON.stringify(req.body)}`;

const hashForVerify = crypto
  .createHmac('sha256', WEBHOOK_SECRET_TOKEN)
  .update(message)
  .digest('hex');

const computedSignature = `v0=${hashForVerify}`;

return signature === computedSignature;
```

`signature` is the header's value, and `WEBHOOK_SECRET_TOKEN` is the secret. Hannah's version skipped the `v0:` prefix and timestamp in the message and the `v0=` prefix on the hash.